Billing a linked customer for a Claude request takes nothing beyond the credential when the credential is that customer's own OAuth access token. This holds for two endpoints, `/v1/messages` and `/v1/chat/completions`, in the Linked billing beta of Claude Platform OAuth. Each such token can bill just one customer, and sending it directs the charge to them. You can leave out both `billing_policy` and the `anthropic-user-profile-id` header.